Daniel manages recruiting operations and has given Claude access to his applicant tracking and scheduling systems. He would like it to carry a whole process from start to finish the way an experienced coordinator would, and he is unsure what else it needs.

Anthropic's guidance is to pair his connections with skills. The Model Context Protocol (MCP) is how the tools arrive: MCP servers give the agent access to tools and data in outside systems. Skills hold the procedural knowledge of how to use those tools, and they let Claude orchestrate workflows end to end. Anthropic says that combining MCP servers with skills allows Claude to act more like a domain specialist. Daniel would keep his MCP servers for access and add skills describing how his team's work is done.